**I start Claude Code from a wrapper I can't edit, so I can't add flags. Can I still load my local plugin?**

Yes, on Claude Code v2.1.280 or later. Normally you would pass `--plugin-dir`, the flag that loads a plugin from disk for one session. When adding that flag isn't possible, put the plugin's path in the `CLAUDE_CODE_PLUGIN_DIRS` environment variable. The paths you list there need to be absolute.

Two limits apply. Project settings and local settings can't set `CLAUDE_CODE_PLUGIN_DIRS`, so it has to come from somewhere else. Managed settings can also switch it off, together with `--plugin-dir` itself. If your version is new enough and the plugin still doesn't appear, check whether managed settings have disabled both.